**Attaching a file resource to a beta session from Go**

A Go program that needs to put a file resource on an existing beta session makes a POST request to /v1/sessions/{session_id}/resources. The result is typed `*anthropic.BetaManagedAgentsFileResource`. Developers who expect a `New` method, as on `client.Beta.Sessions` itself, will not find one here, because the Anthropic Go SDK exposes this request as `client.Beta.Sessions.Resources.Add`. Its full signature shows the session ID coming before the params struct:

```go
client.Beta.Sessions.Resources.Add(ctx context.Context, sessionID string, params anthropic.BetaSessionResourceAddParams) (*anthropic.BetaManagedAgentsFileResource, error)
```